The lemlist plugin, according to its listing in the Claude marketplace, lets users do three kinds of work through natural conversation: manage lemlist campaigns, search leads and analyze performance. The listing states this in one sentence: "Manage lemlist campaigns, search leads, analyze performance - all through natural conversation."